# How to turn things back on after importing a Claude Desktop on 3P export

Claude Desktop on third-party (3P) keeps a user's conversations and settings on the device. One way to move them is to export a zip file on the old device and import it on the new one. After the import, several items need attention before they work as they did.

**Read the import's last screen.** Plugins, skills, and scheduled tasks from an export file arrive turned off, even the ones that were on before. The last screen names the ones that were on, so use it as your list.

**Turn on plugins and skills.** Go to **Plugins > Your plugins > Show all** and look under **Not active**. Turn on the ones you want, and enter any keys or settings a plugin needs.

**Turn on scheduled tasks.** Turn each task off on the old device first, or it runs on both devices. Then go to the right place for its kind:

* For a task in the Claude tab, go to **Scheduled** in that tab. If the task used folders or files, choose them again.
* For a Code scheduled task, go to **Scheduled** in the **Code** tab.

**Check your local MCP servers.** The export doesn't carry the programs that these servers run, and each server's command still has the old device's paths. Install the programs at the same paths, or change the paths in the config file.

**Block tools again.** A tool that you blocked on the old device isn't blocked on the new one. Go to **Plugins > Your plugins > Show all**, select the server, and open the **Permissions** tab to block it.